Customers of a bike-rental chatbot send one-line questions, yet the token counts are far larger than those questions suggest. The developer has given Claude functions for availability, prices and bookings, and wants to know where the extra tokens originate.

Tool use on the Claude API adds tokens from three places that the developer can inspect:

- The `tools` parameter of the request, which holds tool names, descriptions and schemas.
- `tool_use` content blocks, in which Claude states the call it wants. These count in both API requests and responses.
- `tool_result` content blocks, in which the application returns a call's outcome. These appear in API requests.

For the chatbot, a long booking schema adds tokens, and so does an availability result that lists every bike in every shop. Separately from these three, the API includes a special system prompt that enables tool use, which has its own token count.